Clerk's plugin page in the Claude marketplace has a "Tools" heading with two entries:

```
clerk_sdk_snippet
list_clerk_sdk_snippets
```

No other tools appear on the page. The listing gives these names without individual descriptions or parameters. It describes the plugin as a whole as offering up-to-date SDK (software development kit) snippets and implementation patterns for adding Clerk authentication to an app through Claude.